Does direct prompting of Claude on Google Cloud depend on who manages the offering? It does not. The Google managed variant has an "Available" status covering all models, and the Anthropic managed variant has exactly the same one. Their full platform names are Claude Models on Google Cloud (Google managed) and Claude Models on Google Cloud (Anthropic managed), and the feature that both provide under that status is the Messages API.